**Can I type `*` in Allowed websites so my Claude Tag custom connector's API key works for whatever host Claude ends up calling?**

No. The **Allowed websites** field doesn't accept `*` alone, because a credential in Claude Tag is always limited to specific hosts. The field is meant for the API's host, for example `api.example.com`, and the credential is sent only to the hosts you list there.

Wildcards aren't banned outright. One is allowed as the leftmost label of a hostname, the position that `api` occupies in `api.example.com`. If the service uses more than one host, make sure each is covered by what you enter, since an unlisted host never receives the credential.